A site supervisor for a renovation company runs four jobs at once. Each morning he opens every project board to see what slipped, what is due, and what the crews finished, and on Fridays he repeats the exercise for the whole week.

If those boards are in MeisterTask, its listing in the Claude marketplace describes a shorter route. The MeisterTask MCP server connects a MeisterTask workspace to an AI assistant, and according to the listing, once authorized the assistant can run daily standups and weekly reviews. It does this by summarizing three kinds of work across projects: overdue, due, and recently completed. The supervisor can ask for the morning standup and get all four jobs in one summary, then ask for the weekly review on Friday instead of assembling it board by board.